# Migration guide: rewriting a Claude call from TypeScript to Go

Suppose a Node prototype is being rebuilt as a Go service. Both versions call the Messages API with Claude Opus 5.6, the model for complex projects such as long-running agentic coding and knowledge work. The language has no bearing on the listed rate of $4 per million input tokens and $20 per million output tokens. Organizations on zero data retention should check the data retention requirements before choosing this model.

**Before: the Anthropic TypeScript SDK**, added with `npm install @anthropic-ai/sdk`.

```typescript
import Anthropic from "@anthropic-ai/sdk";

const client = new Anthropic();
const message = await client.messages.create({
  model: "claude-opus-5-6",
  max_tokens: 1024,
  messages: [{ role: "user", content: "Hello, Claude" }]
});
console.log(message.content);
```

**After: the Anthropic Go SDK**, added with `go get github.com/anthropics/anthropic-sdk-go/v2`.

```go
package main

import (
	"context"
	"fmt"
	"log"

	"github.com/anthropics/anthropic-sdk-go/v2"
)

func main() {
	client := anthropic.NewClient()
	hello := anthropic.NewTextBlock("Hello, Claude")
	params := anthropic.MessageNewParams{
		Model:     anthropic.ModelClaudeOpus5_6,
		MaxTokens: 1024,
		Messages:  []anthropic.MessageParam{anthropic.NewUserMessage(hello)},
	}
	message, err := client.Messages.New(context.TODO(), params)
	if err != nil {
		log.Fatal(err)
	}
	fmt.Println(message.Content)
}
```

**What to translate**

1. The constructor `new Anthropic()` becomes `anthropic.NewClient()`.
2. The method name changes from `messages.create` to `Messages.New`, and a context goes in as the first argument.
3. The model ID string `"claude-opus-5-6"` is replaced by the constant `anthropic.ModelClaudeOpus5_6`.
4. The object literal turns into an `anthropic.MessageNewParams` value, where `max_tokens` is spelled `MaxTokens`.
5. The user's text is wrapped twice, first by `anthropic.NewTextBlock` and then by `anthropic.NewUserMessage`.
6. TypeScript awaits the result, whereas Go returns a message and an error together.
7. The reply moves from `message.content` to the capitalized `message.Content`.